**`nextCursor` in MCP's `ListPromptsResult`**

`nextCursor` is an optional string in `ListPromptsResult`, the result that a server returns for `prompts/list` in version 2026-07-28 of the Model Context Protocol (MCP) specification. It is an opaque token that represents the pagination position after the last returned result. When the field is present, more results may be available, although its presence is not a guarantee that more prompts exist.

```json
"nextCursor": "next-page-cursor"
```